Ravi administers a caching proxy in front of several tool servers. For each one he keeps a configuration note saying whether its self-description can be stored once for everybody or must be stored per caller, and the notes are guesses.

Servers on Model Context Protocol (MCP) version 2026-07-28 state this themselves. The `DiscoverResult` returned for `server/discover` has a required `cacheScope` field that takes `"public"` or `"private"` and indicates the intended scope of the cached response. It is analogous to HTTP `Cache-Control: public` versus `Cache-Control: private`. With `"public"`, the response has no user-specific data and may be served across authorization contexts. With `"private"`, it may be reused only within the same authorization context, and caches MUST NOT be shared across contexts. Ravi reads the field instead of his notes and uses `ttlMs` for the duration.